Sizing a market or assessing a founding team is an open question for an investment team, and the deliverable can be a cited report or a diligence checklist with findings. An agent arrives at that result by splitting the question into subquestions and looking for evidence in independent sources. This method falls under the use case "Conducting deep research, diligence, and red-teaming" in Anthropic's guide "The AI investment firm."